Meta Ads by Markifact is a plugin in the Claude marketplace that lets a user create, manage and report on Meta Ads from inside Claude. Meta Ads here means advertising on Facebook and Instagram. Markifact is the plugin's maker, and the marketplace files the plugin under two categories, Marketing and APIs.